One test helps decide how to build a feature on the Claude API: does the task need something the model cannot do from text alone? The answer is yes when something must change in the world, when the information is current or lives outside the model, when the output must have a guaranteed structure, or when an existing system has to be called. Each of these situations is a fit for tool use, where the developer declares operations and Claude determines when and how to call them.